**Q: I've been storing the `slch_` IDs of our Claude Tag Slack channels on the assumption that a given Slack channel keeps the same one forever. Safe?**

Not entirely. The `id` returned by the Anthropic Terraform provider's `anthropic_beta_claude_tag_slack_channels` data source starts with `slch_` and stays the same for as long as the channel is set up, with one exception: a channel that is not configured can get a new one. A channel that is removed and then set up again has a new `id` too.

After such a change the old `id` keeps returning 404. To find the new one, look the channel up by its Slack identifiers, which in this data source means the `slack_workspace_id` and `slack_channel_id` arguments.